**A colleague shared her Claude Science chat with me, and I'd love to run a few more steps on her results. Do I have to start from scratch?**

No. On Team and Enterprise plans without HIPAA compliance enabled, you can build on a Claude Science chat that someone in your organization shared. Open the shared chat on a computer, then start your own chat in one of two ways.

To carry the analysis further, select **Continue in your own chat** at the bottom and tell Claude what to do next.

To ask about one result, open a figure or table, click the part you're curious about, and send a comment. That comment goes to Claude in your new chat. Either route leaves your colleague's chat unchanged.